**`iter.Next`, `iter.Current` and `iter.Err` with `Events.ListAutoPaging` (Go SDK, beta)**

These three methods drive the auto-paginating iterator that `client.Beta.Sessions.Events.ListAutoPaging` returns for a Claude Managed Agents session. The call takes a session ID and `anthropic.BetaSessionEventListParams{}`. `Next` controls the loop, `Current` supplies an event with `Type` and `ID`, and `Err` is checked after the loop ends. Pagination is handled by the SDK.

```go
iter := client.Beta.Sessions.Events.ListAutoPaging(ctx, session.ID, anthropic.BetaSessionEventListParams{})
for iter.Next() {
    event := iter.Current()
    fmt.Printf("%s: %s\n", event.Type, event.ID)
}
if err := iter.Err(); err != nil {
    panic(err)
}
```